Reporters in a newsroom leave Claude Desktop open for days, so an update that's ready can sit unapplied. The help desk lead would like everyone on the new version within a day and has been posting "please restart" reminders in chat.

The policy key `autoUpdaterEnforcementHours` replaces the reminders. It sets the hours before Claude is forcefully restarted to apply a prepared update. The value is an integer from 1 to 72, and the default is 72, so the wait can be shortened but not extended past three days. An administrator on a Team or Enterprise plan could set 24 hours on Windows, once the registry key exists:

```powershell
Set-ItemProperty -Path "HKLM:\SOFTWARE\Policies\Claude" -Name "autoUpdaterEnforcementHours" -Value 24 -Type DWord
```

On macOS the key goes in a configuration profile for `com.anthropic.claudefordesktop`. On the Enterprise plan it is also available in Organization settings (beta).